**Q: Ctrl+E on a Bash permission prompt explains the command, right? A teammate showed me that in Claude Code a while back, and I want to bind it to another key.**

That describes versions of Claude Code before v2.1.257. In those versions, the keybinding action `confirm:toggleExplanation` was bound to `Ctrl+E` by default. Pressing it on a Bash or PowerShell permission prompt showed a model-generated explanation of the command.

Your teammate was probably running one of those earlier versions. The action isn't among the current actions of the `Confirmation` context, the set of bindings for permission and confirmation dialogs, so on v2.1.257 or later don't plan on rebinding it in `~/.claude/keybindings.json`.